The operations lead at a coworking space operator edits permitted networks by hand in a Claude settings page, while her developer wants to do the same from a script. He asks whether the two will drift apart, and whether the script can also switch the restriction off during an outage.

They will not drift. The IP allowlist Admin API (beta) and the settings page in the Claude Console or claude.ai act on one and the same list, so a range that the script writes through `POST /v1/organizations/ip_allowlist` lands in the list that she edits. The switch is a different matter: the API can't turn the allowlist on or off. That is done on the settings page by someone who manages the allowlist, such as an admin or owner. The script can still see the current state in the `enforcement` field of a response.